A request that says "blind teaser" or "anonymous profile" matches a trigger phrase for a skill that writes one-page company summaries with the company's identity withheld. The same is true of "one-pager for process", "draft teaser for sell-side" and the single word "teaser". All five phrases belong to the `teaser` skill, which Anthropic publishes in the Investment Banking plugin of the GitHub repository anthropics/financial-services.